**Keying MCP Registry records correctly**

Hiro is building an internal catalog from MCP Registry data, covering Model Context Protocol (MCP) servers. He used the endpoint address as his database key and merged rows that shared it. Now some entries show settings from one publisher beside a description from another.

The key is the problem. Consumers of the MCP Registry, currently in preview, should identify a record by server name and version, not by remote URL. Looking up a URL may match multiple server names, and each of those has its own metadata, headers and template variables.

Hiro rebuilds the table around the `name` and `version` pair, such as `com.example/acme-analytics` at `2.0.0`, and keeps records with the same URL apart. He removes the merge step, and also the "same owner" badge, because a shared URL shows neither publisher ownership nor endorsement.